A JSON body with `"type": "bundle_domain"` is what the example 200 response of the Claude API's beta Get Bundle Domain endpoint for Claude Tag looks like. Alongside `type`, that example holds the rule's `id` and `bundle_id`, the `action` and `match` objects, `read_only`, and the timestamps `created_at` and `updated_at`. The body represents one network rule of a Bundle, and the object's name is `BetaClaudeTagBundleDomain`.